A construction project manager is starting a new job and wants help with the filing in Box. He needs a fresh folder, a look at last year's kickoff notes, and a way to store both a new document and a revised copy of an old one.

Six file and folder tools in the Box connector for Claude line up with those needs. For reading, there are `get_file_content`, `get_file_details` and `get_folder_details`, which cover a file's content, a file's details and a folder's details. For writing, `create_folder` makes the folder, `upload_file` uploads the new document, and `upload_file_version` uploads a version of an existing file. He should confirm one thing first: binary file uploads and downloads require an administrator to enable the relevant Box MCP Server tools.